An architecture firm's drawing-review agent is moving to a new client library that reads `PLANS_TOKEN`, while the stored secret is named `PLANS_API_KEY`. The developer looks for a way to rename it in place.

Claude Managed Agents vaults (beta) don't allow that. Each credential has a key: `secret_name` for `environment_variable` credentials, and `mcp_server_url` for MCP credentials. Both keys are immutable. To change one, archive the existing credential and create a new one with the new name or URL. The developer needs the secret on hand for this step, because stored values are write-only and never returned.

The key must also be unique among a vault's active credentials. If the migration script runs twice and tries to create `PLANS_TOKEN` again in the same vault, the second call returns a 409. To replace just the secret value under an unchanged key, update the credential.